During volunteer planning calls, a food bank organizer wants the meeting bot to type each new to-do where everyone can read it. The programmer helping her isn't sure that every build of the SDK allows this.

According to the Zoom plugin's "High-Level Scenarios for Meeting SDK Linux" guide, some SDK versions support in-meeting chat, so a bot shouldn't assume it. The plugin is partner-built and sits in the anthropics/knowledge-work-plugins repository. Its pattern makes two checks before posting an AI insight:

```cpp
auto* chat_ctrl = meeting_service->GetMeetingChatController();
if (chat_ctrl) {
    if (chat_ctrl->CanSendChat()) {
        chat_ctrl->SendChatTo("AI detected action item: ...");
    }
}
```

The first check confirms that the chat controller returned by `GetMeetingChatController()` is non-null. The second confirms that `CanSendChat()` is true. `SendChatTo` runs only when both pass; otherwise the bot skips the message. This follows the guide's general rule to check `CanXXX()` before calling `XXX()`.